**List RBAC Groups with curl**

List RBAC Groups, the Claude API endpoint at `GET /v1/organizations/rbac_groups`, can be called from a shell with curl. The command below sets `anthropic-version` to `2026-10-21` and passes the API key, read from the `ANTHROPIC_API_KEY` environment variable, as a Bearer token in the `Authorization` header. It returns the RBAC Groups in the Claude Enterprise tenant, and it works for Claude Enterprise organizations only.

```bash
curl https://api.anthropic.com/v1/organizations/rbac_groups \
    -H 'anthropic-version: 2026-10-21' \
    -H "Authorization: Bearer $ANTHROPIC_API_KEY"
```